**Turning a connector on or off for one conversation**

After a custom connector to a remote Model Context Protocol (MCP) server has been configured, you decide conversation by conversation whether Claude has it enabled. Every configured connector comes with a toggle for that purpose. To see the toggles, click the "+" button at the lower left of the chat interface and choose "Connectors."